Within a `text_editor_code_execution_tool_result` block of the Claude Messages API, the fields show which kind of result an object is. The optional numbers `old_start`, `old_lines`, `new_start` and `new_lines`, and the optional string array `lines`, any of which may be null, belong to `text_editor_code_execution_str_replace_result`. The required boolean `is_file_update` belongs to `text_editor_code_execution_create_result`.

```json
{
  "type": "text_editor_code_execution_str_replace_result",
  "lines": null,
  "old_start": 10,
  "new_start": 10
}
```

```json
{"type": "text_editor_code_execution_create_result", "is_file_update": false}
```